A data science lead asks IT to add a model to her team's list and give them one more project folder in Claude Desktop. IT usually schedules a restart window for such requests.

On Claude Desktop 20.12914.0 or later, these changes from a bootstrap server (the organization's HTTPS endpoint that returns per-user configuration) need no restart:

- changing `inferenceModels`
- setting `artifactsDesignEnabled` or `artifactsSlidesEnabled` to `false`
- adding a folder to `allowedWorkspaceFolders`, provided the entry has no `isDefaultSelected` and its `mode` isn't `ro`
- making a folder writable
- removing the `allowedWorkspaceFolders` key

There is one catch. When the response also changes a setting that does need a restart, the new model list and the folder changes wait for that restart. On versions before 20.12914.0, the model list always applies only after a restart. IT confirms the team's version, sends only the model and folder edits, and skips the window.